Hannah maintains a signup form whose private fields are marked inconsistently: some have a CSS class and others have a data attribute. She wants all of them hidden when a support agent views the page alongside a customer. The Zoom Cobrowse SDK, as shown in the partner-built Zoom plugin's co-browsing guide (anthropics/knowledge-work-plugins), handles this through privacy masking, configured with a `piiMask` object in the settings:

```javascript
const settings = {
  piiMask: {
    maskType: "custom_input",
    maskCssSelectors: ".pii-mask, .sensitive, [data-private]",
    maskHTMLAttributes: "data-private=true"
  }
};
```

In this example `maskType` is `"custom_input"`. The `maskCssSelectors` string lists comma-separated selectors covering two classes and one attribute, and `maskHTMLAttributes` names the attribute and value `data-private=true`. On the customer page, the settings object is passed to `ZoomCobrowseSDK.init`, so that the matching customer data is hidden from the agent.